While listing what a set of detection rules can dependably catch, leave out the Security posture page being switched off or on. Such a rule works from recorded activities, and these switches are not recorded every time, so a rule that stays quiet does not show that the page kept its state. The gap lies in the Activity Feed of Anthropic's Compliance API, which otherwise logs changes to attestations on that page.